**Limiting Claude apps gateway to its own three secrets**

In an AWS account shared with other workloads, a read policy written with `*` can reach secrets that don't belong to Claude apps gateway. To avoid this, give each of the gateway's secrets (`gateway-jwt-secret`, `gateway-oidc-client-secret`, `gateway-postgres-url`) its own ARN entry. Secrets Manager adds six random characters at the end, so each entry needs a pattern for precisely those six:

```text
arn:aws:secretsmanager:${AWS_REGION}:${ACCOUNT_ID}:secret:gateway-postgres-url-??????
```

That pattern is the trailing `-??????`, used on every ARN in the worked AWS example's `read-gateway-secrets` policy.